Templates and visualisations are the two objects named by a set of five list and get tools available to Claude. On the template side are `flourish_list_templates` and `flourish_get_template_details`. On the visualisation side are `flourish_list_visualisations`, `flourish_get_visualisation_data` and `flourish_get_visualisation_settings`. Together they account for half of the ten tools that the Claude marketplace shows for the Flourish Connector, a plugin for building editable Flourish charts.